To turn a token count into dollars for a Claude model, divide the count by one million and multiply by the listed rate. Four million output tokens on Claude Haiku 4.5, at $5 for every million, come to $20. The rates work this way because Anthropic quotes them in US dollars per MTok, its abbreviation for a million tokens. When an estimate needs the latest numbers, claude.com/pricing, the Claude pricing page, carries the most current pricing information.